Once the API calls of an audit are finished, two checks remain that the Claude Tag API (beta, Claude Enterprise organizations only) can't perform. One concerns Slack Enterprise Grid workspaces that were never set up and so aren't listed. The other concerns Bundles, meaning named sets of access like connectors and repositories, whose attachment is neither a channel nor a workspace and so isn't among their targets. An administrator carries out both checks in claude.ai.